After scanning a large, old inventory system, Dmitri got a report with only a handful of findings. He has worked in that code for years and expected more.

A thin result from one run of the Claude Security plugin in Claude Code has known remedies on a large repository. Scan effort is the setting that decides how deep a scan goes, and Dmitri's run used the default, `medium`. He has three options: choose `high` scan effort, scan a second time, or do both. Each of these can report findings that a single `medium` scan doesn't.

The `high` level does what `medium` does and then hunts further for vulnerabilities in the same code. Dmitri requests it by naming it at the prompt, for example `/claude-security scan my public API code at high`. Token cost grows with scan effort.